A startup's chief technology officer is comparing a vendor's tool for choosing which tests to run against building one in-house, and he needs a load figure to evaluate both. Sachin Malhotra gives one in his September 14, 2026 article on scaling test impact analysis (test selection) at Anthropic. His advice to engineering teams: "whether you build or buy, assume your architecture will be at a 25x load within two quarters." The number matches Anthropic's experience, where continuous integration (CI) jobs grew 25x over six months. Malhotra attributes that growth to engineers shipping far more code, Claude's large role in reviewing and approving pull requests, and a 10x rise in the number of tests. Following his advice, the CTO would judge both the vendor's tool and the in-house design against 25 times today's load.